A data engineer saw a ported config writer emit `Infinity` where the old Python tool had written `inf`. Python's `str(float)` and JavaScript's `String(number)` format numbers differently.

In the run1-toml difference report from Anthropic's code-migration-kit-with-claude-code repository, the rulebook-guided port of toml 0.10.2's encoder (Translation A) produced `"Infinity"` and deferred the issue with a `TODO(port)`, while the scratch port (Translation B) matched Python exactly. Amendment 3 proposed a float-formatting row for S2, the rulebook section containing the int/float→number row. It would mandate `nan`, `inf` and `-inf` for non-finite values. Because that mapping is closed-form and matches both Python and TOML exactly, no TODO would be permitted. Remaining exponent-form divergences, such as `1e-05` versus `0.00001`, would be listed as accepted-with-marker.